Anyone reading a clinic draft can see what the student did and what the AI skill did, because a standard line is always part of the output. It begins "Pedagogy mode: [assist/guide/teach] — set by your supervisor's guide" and goes on to describe the student's contribution against the skill's. The line is required in all three postures, the supervisor's settings for how much Claude drafts. Claude receives this instruction from the draft skill in the legal-clinic plugin of Anthropic's claude-for-legal repository.